**What keeps a server-side fallback conversation from bouncing back?**

A multi-turn conversation should not jump back to the Claude model that refused once another model has picked it up. With server-side fallback on Claude Platform, subsequent turns stay with the model that gave the answer. If Claude Fable 5.2 declines and the permitted fallback `claude-fable-5-1` responds, the next exchanges continue on Claude Fable 5.1. The mechanism responsible for this is called sticky routing. Claude Haiku 5.5 is outside it, because that model has no server-side fallback at all.